**Letting job candidates show their skills in action**

Hiring on skills requires some way to observe those skills, and a resume only describes them. One answer is an AI-powered job simulation, in which a candidate works through a realistic workplace scenario and shows real ability. Such simulations, running on Claude and used alongside conventional resumes, are the product of Skillfully, a small North American company in the recruiting industry. Anthropic profiled Skillfully in a case study for the Claude Platform.